**A script that crashes when someone stops sharing**

Mei maintains a Python script that keeps a list of Claude conversations her team currently shares. It sometimes fails with a `KeyError` while processing the record of a colleague taking a share down.

The record is `claude_chat_snapshot_deleted`, the Compliance API activity from `GET /v1/compliance/activities` that logs a user deleting, or unsharing, a chat snapshot. Her script looked up `claude_chat_id` directly, but on this activity that field is optional and may be null. Only `claude_chat_snapshot_id` is always there, so she keys her list on the snapshot:

```python
if activity.get("type") == "claude_chat_snapshot_deleted":
    shared.pop(activity["claude_chat_snapshot_id"], None)
    chat_id = activity.get("claude_chat_id")  # may be missing or None
```

The conversation ID now serves as extra detail when the activity includes it.